The maintainer of a small open-source client for the Model Context Protocol (MCP) has little spare time. He worries that every new idea from the community will land in the core protocol and that he will have to implement each one to keep up.

MCP extensions address this worry. SEP-2133, a Standards Track proposal created on 2025-01-21 that reached Final status, established a lightweight framework for extending MCP through optional, composable extensions. It defined a governance model and a presentation structure for them, so that the ecosystem can evolve while the core protocol stays stable. People can experiment with new capabilities without forcing adoption across all implementations, and the community gets clear extension points to propose, review and adopt added functionality.

Because extensions are optional, he can adopt those that suit his client. SEP-2133 is a historical record, so he should check the current MCP specification for authoritative requirements.